**`between_tools` is exclusive to Claude Sonnet 5.5**

`thinking: {"type": "between_tools"}` turns off up-front thinking, and Claude Sonnet 5.5 is the single model that accepts it. Every other model in the Claude API, Claude Sonnet 5.6 among them, answers with a 400 `invalid_request_error` whose message starts:

```text
"thinking.type.between_tools" is not supported for this model.
```

Two fixes work. Remove the `thinking` field (named `Thinking` in the C# and Go SDKs), or replace its value with one that the target model accepts.